**Listing deployment runs on Google Cloud: which permission is checked?**

Listing deployment runs with `GET /v1/deployment_runs` looks like a list operation, but Claude Models on Google Cloud (Anthropic managed) does not check `deployments.list` for it. That permission is reserved for `GET /v1/deployments`. The run list, a single run at `GET /v1/deployment_runs/{deployment_run_id}` and a single deployment at `GET /v1/deployments/{deployment_id}` all depend on `deployments.get`. Every predefined role has it: Admin (`roles/claude.admin`), User (`roles/claude.user`) and Viewer (`roles/claude.viewer`).